Lena, newly hired as an account manager at a casting house, is pricing a job for a distributor. She searches the shared drive for earlier quotes to that company and finds nothing. She is tempted to assume they are a first-time buyer and to pitch the price accordingly.

The quote-build skill in the Claude for Manufacturing plugin treats that empty search differently. It normally reads prior quotes, for example from Microsoft 365. When no prior quotes are available for a customer, the skill tells Claude to state that there is no precedent for that customer. It does not read the absence as a new relationship. Lena is told what is actually known, which is that no earlier quote was found, and nothing is concluded about the history between the two companies.